**Auditing a Claude bill line by line for US-only inference**

An analyst is checking five usage lines. The dollar amounts are illustrative: each line would cost $200 at its model's standard rate. US-only inference means the model ran solely on US-based infrastructure, requested with `inference_geo: "us"`.

**Line 1: Claude Sonnet 5.6, first-party Claude API, `inference_geo: "global"`.** Global routing carries standard pricing. Expected: $200.

**Line 2: Claude Sonnet 5.6, Claude Platform on AWS, `inference_geo: "us"`, mostly cached prompts.** Claude 4.6 and later models are charged 1.1x for US-only inference, and caching earns no exemption. Cache writes and cache reads are multiplied just as input and output tokens are. Expected: $220. The Claude API and Claude Models on Google Cloud (Anthropic managed) would apply the identical multiplier.

**Line 3: Claude Haiku 5.5, `inference_geo: "us"`, prompts of 150,000 tokens.** Prompts over 100,000 tokens have higher long-context prices on Claude Haiku 5.5. The 1.1x factor is applied to those higher prices. If they total $200, expect $220.

**Line 4: Claude in Microsoft Foundry, Azure-hosted deployment of type US Data Zone Standard.** The `inference_geo` parameter doesn't apply on Foundry, but this deployment type carries the same 1.1x multiplier. Expected: $220.

**Line 5: a legacy model in a workspace migrated from the old global routing opt-out.** The migration to the new geo controls left legacy model pricing untouched. Expected: $200. Claude 4.6 and later models in that workspace follow current data residency pricing, with 1.1x for US-only inference.

Usage on Amazon Bedrock or Claude Models on Google Cloud (Google managed) can't be checked this way. Partners operate those platforms and set their own regional pricing.